The codebase of a used-car marketplace labels every external function with its origin, in the style of `example-mcp_echo`. A developer hand-writing a frozen list of a remote server's tools is about to follow that habit.

That would be the wrong name. In the MCP connector (beta) on the Claude Messages API, a pinned tool list sits in the `tools` field of an `mcp_toolset`, and it needs the `mcp-client-2026-09-15` or `mcp-client-2026-11-21` beta header. Every entry has three parts: `name`, `description` and `input_schema`. The `name` is written the way the Model Context Protocol server lists it, with no server name attached:

```json
{
  "type": "mcp_toolset",
  "mcp_server_name": "example-mcp",
  "tools": [
    {
      "name": "echo",
      "description": "Returns the text it receives.",
      "input_schema": {
        "type": "object",
        "properties": { "text": { "type": "string" } },
        "required": ["text"]
      }
    }
  ]
}
```

The server is identified by `mcp_server_name`. Copying entries from a response's `mcp_tool_listing` block yields the names in the right form.